**Inspecting, downloading or deleting a file from a chat**

A file that chat messages refer to can be examined without fetching its bytes, downloaded in binary form, or removed for good through Anthropic's Compliance API. All three actions identify the file by `claude_file_id`. Metadata alone comes from `GET /v1/compliance/apps/chats/files/{claude_file_id}` (Get file metadata). The bytes come from `GET /v1/compliance/apps/chats/files/{claude_file_id}/content` (Download file content). Removal is irreversible and uses `DELETE /v1/compliance/apps/chats/files/{claude_file_id}` (Delete file).